Dividing exit equity value by equity invested gives a private equity deal's multiple on invested capital, or MOIC. Finding the rate r for which Equity Invested × (1 + r)^n = Exit Equity Value gives its internal rate of return, or IRR, provided that the calculation is adjusted for any interim cash flows. These two definitions appear among the key formulas of returns-analysis, a skill in Anthropic's GitHub repository anthropics/financial-services.